**Q: We use the Claude API, Claude Managed Agents, and Claude Code on different teams. How does each one get an advisor model?**

All three support the advisor strategy, in which a smaller executor model runs the loop and consults a frontier model for plans and corrections.

- **Claude API:** add the advisor tool to your request. The tool is a beta feature.
- **Claude Managed Agents:** give the session an advisor.
- **Claude Code:** it supports the advisor tool too; see https://code.claude.com/docs/en/advisor.

After enabling it, measure how often the executor consults on your tasks. An advisor helps only when consulted, and the advisor tool's definition adds about 1,000 prompt tokens per request even when no consultation happens.